**A Java build that can't connect although its hosts are allowed**

Listing a host in `egress.allowed_hostnames` doesn't help a program that never locates the proxy. In self-hosted Claude Managed Agents with the egress gateway on, sandbox traffic leaves only through that gateway, so a tool that ignores proxy settings in its environment reaches no host at all. Maven and Gradle are Java examples. The settings they skip are `HTTPS_PROXY` and related variables, which are how sandboxes find the gateway.